A release engineer, Anna, has been building a launch checklist with Claude one-to-one and pasting each version into the team's channel. Teammates fix mistakes in the pasted copy, the same mistakes return in the next version, and she goes on holiday Friday with the checklist unfinished.

In Claude Tag, this work belongs in a channel rather than a direct message (DM). Nobody else can see or continue a DM: a colleague cannot add what they know, correct Claude's answer, or pick the task up while Anna is away. When she pastes a DM result into a channel later, any correction happens where Claude does not learn from it.

Anna should ask Claude for the checklist in the team channel itself. A correction said to Claude in a public channel helps everyone in that channel, and teammates can carry the task on during her holiday.